Error handling that watches only HTTP status codes will miss a failed summary on the Claude API. The status is 200, yet no `compaction` block arrives and `content` holds nothing. The explanation sits in `stop_reason`, passed through from the summarization call. Output that got truncated shows `max_tokens`, a summarization prompt that didn't fit shows `model_context_window_exceeded`, and a call that wrote no text shows `end_turn`. The remaining possibilities are `refusal` and `tool_use`. This is how on-demand compaction (beta `compact-2026-09-04`) reports that it wrote no summary.